During a charity livestream, a donation thank-you bot once sat waiting on a Claude call long after the moment had passed. Its Rust code had never said how long a call may take.

In the Anthropic Rust SDK (beta), a request times out after 10 minutes by default. The `timeout()` method changes that limit at either of two levels. On the client builder, it sets the default for all requests:

```rust
let client = ClientBuilder::from_env()
    .timeout(Duration::from_mins(1))
    .build()?;
```

On a single call, it applies to that request:

```rust
let message = client
    .messages()
    .create(params)
    .timeout(Duration::from_secs(20))
    .await?;
```

The bot could use one minute in general and 20 seconds for on-air messages. Timeouts are among the errors that the SDK retries, up to two times by default, and `max_retries()` configures or disables those retries.